# Design note: built-in defaults in a Claude Code gateway deployment

**Context.** Our developers run Claude Code through an LLM gateway, the service we operate to forward requests to our model provider. Telemetry is turned off, and the gateway publishes a model under the alias `prod-opus`. This note records where the installed Claude Code version supplies defaults for us and how we handle releases.

**Feature flags.** With telemetry off, a session doesn't fetch feature flags from Anthropic. Sessions on a cloud provider are in the same position. Such sessions take their flag values from defaults built into whichever Claude Code version is installed, so a release that alters a default changes behavior for our developers immediately on upgrade, without an error.

*Decision:* we pin the version, because the pin is the setting that keeps these defaults constant. It takes the form of `requiredMaximumVersion`, or `DISABLE_UPDATES` for an organization that distributes Claude Code through its own channel.

**Unrecognized model IDs.** Claude Code treats `prod-opus` as an ID it doesn't know. It therefore applies default assumptions about the context window, the effort parameter, and adaptive reasoning. That state ends in one of two ways: we map the ID, or a later version comes to recognize it.

*Decision:* we map the alias and don't wait for a release to recognize it.

**Release testing.** Some upgrade problems do show up as errors. When we try a new Claude Code release against the gateway, we check for `400` responses whose message names a new field. Flag defaults and capability assumptions produce no such response, so we review them as separate items in every test.